One client of a bookkeeping assistant can no longer be renewed: the token endpoint answers with an error saying that the grant is invalid. The nightly job keeps resending, and nobody records why it fails.

For Linked billing, the Claude Platform OAuth beta feature where each customer's token bills only them, `invalid_grant` means that the refresh token can't be used now, so stop sending it. Anthropic's Python refresh sample has already saved the record as `held` (with `on_hold=True`) before the call. When the first response carries this error, it keeps the hold and updates the reason:

```python
if error_body(response).get("error") == "invalid_grant":
    save_tokens(connection_id, replace(held, hold_reason="invalid_grant"))
    raise hold_error(connection_id, "The refresh returned invalid_grant.")
```

`error_body` parses the JSON body, and `hold_error` builds a `RefreshOnHoldError`. Before linking the client again, check whether their organization is suspended, in which case keep the token, or whether all customers failed together, which points to a cause on your side.